**How do I cut down the number of secrets lying around for IP allowlist automation in a Claude Console org?**

Start with the automated jobs. In a Claude Console organization, a job can use a short-lived token in place of a stored key, as long as the platform it runs on has an identity provider. The setup is called WIF and is covered in the guide "Manage WIF with the Admin API". Replacing the list through the IP allowlist Admin API (beta) takes an access token in these organizations anyway.

Keys that you still need belong in a secrets manager. Delete the ones you no longer use, and include any Console Admin API keys that you created before you started using this API.